A two-person team building an invoice extraction tool on Claude has graded forty sample invoices against three prompt versions. They want a comparison report and need to know the least data they must assemble.

In the hillclimb eval report tooling, the renderer builds `report.html` from `state.json` (schema v2), where three top-level fields are marked required:

```ts
metrics: Metric[],    // what each example is graded on
variants: Variant[],  // baseline first
examples: Example[],  // every row in the eval set
```

For this team, `metrics` lists the things they grade, such as whether the total was extracted correctly. `variants` holds the three prompt versions, with the original baseline as the first entry. `examples` holds all forty invoices, since it covers every row in the eval set. The other top-level data, such as `source` and `summary`, is optional.